Prompt caching in the Claude API saves the work done on the input message. Claude handles a request in four steps: tokenizing the prompt into smaller pieces, creating embeddings for each token, adding context from surrounding text, and generating the output text. The first three steps are preprocessing of the input, and those are what the cache holds. The fourth step, producing the output, is separate from the saved work.